**Which imports configure tracing on an Anthropic Java client**

Configuring OpenTelemetry tracing in code with the Anthropic Java SDK draws on two packages. Client-wide tracing options, the content mode and per-call tracing options are expressed by `OpenTelemetryOptions`, `OpenTelemetryContentMode` and `OpenTelemetryRequestOptions` respectively, and all three come from `com.anthropic.core.opentelemetry`. Attaching per-call tracing options to a request also needs `RequestOptions`, which is imported from `com.anthropic.core`.

```java
import com.anthropic.core.opentelemetry.OpenTelemetryOptions;
import com.anthropic.core.opentelemetry.OpenTelemetryContentMode;
import com.anthropic.core.opentelemetry.OpenTelemetryRequestOptions;
import com.anthropic.core.RequestOptions;
```